Every Monday, Grace spends hours at her small print shop on the same chores: reorder emails, job summaries, and replies to upset customers. She suspects AI could take some of them, yet her attempts start from scratch each week and she is unsure which chores to keep for herself.

Both problems are covered in the Claude Academy course "AI Fluency for small businesses." First, it teaches learners to decide which repetitive business tasks are good candidates for AI automation and which should stay human-led. Second, it shows how to build a repeatable AI-augmented workflow using three kinds of description: Product, Process, and Performance Descriptions. Learners also plan for Diligence, one of the four competencies in the course's 4D Framework, at every stage. Grace would build her workflow in the final part, "Putting it all together."